**`issue`, `issues` and scoped issue lists in the Linear GraphQL API**

`issue(id:)` fetches one issue from the Linear GraphQL API and accepts either a UUID or a human identifier such as "ENG-123". Its plural, `issues(filter, orderBy, first, after)`, lists issues across the whole workspace. The linear-api skill's reference in anthropics/claude-tag-plugins also lists narrower reads: `viewer` has `assignedIssues` and `createdIssues` for the caller's own issues, and `team(id)`, `project(id)` and `cycle(id)` each have an `issues` list.

```graphql
issue(id: "ENG-123") { id identifier title }
viewer { assignedIssues(...) createdIssues(...) }
```